A field engineer works from a wind farm office where the internet cuts out for minutes at a time. He assumes each outage will end the remote link to his Claude Code session, so he plans to restart the link by hand after every drop.

An unanswered login refresh doesn't end Remote Control immediately. The connection runs on a short-lived credential renewed with his saved claude.ai login. A refresh gets no answer when Claude Code can't reach the login service, the request times out, or the service fails without rejecting the login. Claude Code then keeps Remote Control running and retries while the current credential is still valid. If the service still isn't answering when that credential expires, Claude Code stops Remote Control and reports `OAuth token refresh failed`.

Before v2.1.238, a single unanswered refresh stopped Remote Control.